Tomás maintains the admin tooling for a game studio. His scripts already collect adoption numbers from the Claude Enterprise Analytics API, and a new ticket asks him to add the organization's audit data to the same internal portal. His first plan is to hunt for another analytics endpoint and reuse the key in his config file.

Audit and compliance data comes from a different place on Claude Platform: the Compliance API. It uses its own key types, so Tomás should treat access as a separate setup step.

The key he holds now is an Analytics API key, an Enterprise Admin API key with the `read:analytics` scope, and it serves engagement, adoption, usage and cost reporting. For the audit work, he follows Anthropic's instructions for setting up the Compliance API and provisions the key type that the Compliance API calls for.